# Decision Guide: One Zoom Phone Scope or Several?

Some Zoom Phone endpoints share a granular OAuth scope, and others need separate ones. This guide uses the scopes reference in the Zoom plugin, the partner-built Claude plugin in Anthropic's knowledge-work-plugins GitHub repository.

**The app shows a voicemail and also downloads it.** One scope name is enough. `phone:read:voicemail` is listed for "Download a phone voicemail", "Get voicemail details" and "Get user voicemail details from a call log", and it comes unsuffixed, with `:admin` or with `:master`.

**The app also changes read status or removes messages.** Each action adds a scope. "Update Voicemail Read Status" is paired with `phone:update:voicemail`, and "Delete a voicemail" with `phone:delete:voicemail`. Both are available in the same three forms.

**The app lists both licensed and unassigned Zoom Rooms.** A single scope serves both lists. "List Zoom Rooms under Zoom Phone license" and "List Zoom Rooms without Zoom Phone assignment" each accept `phone:read:list_rooms:admin` or `phone:read:list_rooms:master`.

**The app manages a room's numbers and calling plans.** These are two resources with two actions each, which makes four scope names. Every one must carry `:admin` or `:master`.

| Task | Scope before the suffix |
|---|---|
| Assign phone numbers to a room | `phone:write:room_phone_number` |
| Remove a phone number from a room | `phone:delete:room_phone_number` |
| Assign calling plans to a room | `phone:write:room_calling_plan` |
| Remove a calling plan from a room | `phone:delete:room_calling_plan` |